"Using CLAUDE.md files: Customizing Claude Code for your codebase" is a guide that Anthropic published on November 25, 2025. It describes itself as a practical guide to using CLAUDE.md files, the configuration files that give Claude persistent context about a project. The article walks through how to structure such a file, shares best practices, and offers tips for getting the most out of Claude Code.